Requests from a game studio's dialogue tool to Claude Fable 5.1 on the Claude API come back with a 400 `invalid_request_error`: "In order to access this model, your organization or workspace must have data retention enabled." The studio has a legacy zero data retention (Legacy ZDR) arrangement, and Claude Fable 5.1 is a Covered Model, meaning it requires 30-day retention unless the organization qualifies to use it without. The developer opens the Data retention page in the Claude Console, and it says that the default workspace's retention is managed at the organization level.

When that message appears, the fix is to use a different workspace. He picks one from the dropdown at the top of `platform.claude.com/data-controls/retention`, selects **Standard data retention** (named **Anthropic managed** in some organizations), saves and accepts the terms. Requests to Covered Models from that workspace then succeed.